**Shortening the wait on Claude API calls from Python**

An application that can't wait the default 10 minutes for a non-streaming response can set a shorter limit in the Anthropic Python SDK. One number of seconds is enough for a simple limit, either client-wide or for a single call through `with_options()`. Separate read, write and connect values need an `httpx2.Timeout` object, after `import httpx2`. Both forms go into the option named `timeout`.

```python
import httpx2
from anthropic import Anthropic

granular = Anthropic(
    timeout=httpx2.Timeout(60.0, read=5.0, write=10.0, connect=2.0),
)

client = Anthropic(timeout=20.0)
client.with_options(timeout=5.0).messages.create(
    max_tokens=1024,
    messages=[{"role": "user", "content": "Say hi."}],
    model="claude-opus-5-6",
)
```